A medical billing startup scans its Claude function definitions for patient data before each release, but the script looks only at lists of allowed values. It passes a generated definition that has a field called `jane_roe_claim` and a regular expression that spells out one patient's insurance member number.

Both are violations. For strict tool use, where `strict: true` makes Claude's tool inputs follow the schema, HIPAA eligibility depends on keeping protected health information (PHI) out of the tool schema. That rule names four places in `input_schema`: property names, `enum` values, `const` values and `pattern` regular expressions. All four end up in a compiled schema that is cached without the PHI protections of message content. The script needs to check each of them, the field should become a generic `claim_id`, and the member number should reach Claude through the prompt.